`first_break_turn` and `distinct_dropped_blocks` are fields in the per-conversation summary of `drop_block_probe.py`, a script that replays captured Claude API requests against the preserved-thinking check. The first gives the turn at which the conversation first broke. The second gives the turns of reasoning that the conversation lost. The summary also lists the patterns seen. The probe tells dropped blocks apart by their signature and keeps each block's path in the record.

```text
python3 shared/preserved-thinking-migration/drop_block_probe.py captures/ --yes --json probe.json
```

This replay sends billed requests; without `--yes`, nothing is sent.